**Starting one team on a different model from everyone else**

Sometimes one group in a Claude Enterprise organization should begin its conversations on a model other than the organization-wide choice, such as a coding team that gets more from the most capable model. The organization default does not have to change for this. A setting on the group's custom role takes precedence over it for the members of that role. That setting is the custom role's own default model.